**My colleague wants to look over what a Claude Managed Agents session did. Is there a web page I can send her?**

Send her the session's trace URL. Once `POST /v1/sessions` (beta `managed-agents-2026-04-01`) returns an ID such as `sesn_abc123`, append that ID to the sessions path on platform.claude.com:

```
https://platform.claude.com/workspaces/default/agents/sessions/sesn_abc123
```

Check one segment before sharing it. The word `default` after `/workspaces/` is correct when the API key that you used is in the Default workspace. If your key belongs to a different workspace, replace `default` with that workspace's ID and leave the rest of the path as it is. So the link has two variable parts: the workspace segment, which follows from the API key, and the session ID, which comes from the creation response.